**Should a retired store's contents survive?**

One question settles how to take a Claude Managed Agents memory store (beta) out of service: does its data need to remain? When nothing should be left, including memories and their version history, the permanent option is `DELETE /v1/memory_stores/{memory_store_id}`. When the store should remain but accept no writes and join no new sessions, the option is archiving, done in Python with `client.beta.memory_stores.archive(store.id)`, where `store` is the store object. Neither choice can be reversed, since deletion is permanent and archiving is one-way.